**A login appears three minutes after the sign-out**

A developer at a ticketing marketplace builds a security alert pipeline. It signs a support agent out of Claude at 14:00, and the audit log export later shows that agent signing in at 14:03.

With the beta Claude Enterprise Admin API endpoint `POST /v1/organizations/users/{user_id}/sign_out`, a sign-in already under way can finish during the request or up to 5 minutes after it. The remedy is to send the request again whenever the audit log export, which owners download in claude.ai, or the Compliance API's Activity Feed shows the person signing in afterward.

Those records have a gap: sign-ins to apps such as Claude Code aren't recorded there. If the agent was signing in to such an app, the pipeline has no event to react to, so it should resend the request after 5 minutes. The retry is safe and ends whatever the person gained since the first call.